**Briefing: Files API, Skills API and Enterprise user management leave beta**

*What was announced.* Anthropic published a changelog entry on claude.com titled "Files API, Skills API, and Enterprise user management are now out of beta." The entry says that all three are now stable APIs and that developers can build on them as such.

*Who it is filed for.* The changelog labels this entry by account type. It carries two labels, Enterprise and API.

*What changes in requests.* Two sets of request headers stop being required:

- Calls to `/v1/files`, the path for the Files API, and to `/v1/skills`, the path for the Skills API, no longer need beta headers. Anthropic adds that requests which still send those headers keep working.
- The group endpoints and custom role endpoints of the Admin API no longer need the `ce-user-management` header. This is the header change that comes with Enterprise user management leaving beta.

*What it means for existing code.* A team whose integration already attaches beta headers to its `/v1/files` or `/v1/skills` requests is not broken by the change, since those requests continue to work as sent. New requests to those two paths can be written without the headers. An administrator's script that manages groups or custom roles through the Admin API can leave out `ce-user-management` entirely.